Claude Duet, a proactive agent, works from a description of the result a user wants. The user should describe that result even when unsure whether it is possible. Once the user's apps are connected, Claude Duet might create a file, schedule a meeting, or reason through an idea with them, depending on what the work requires. One caution applies: Claude Duet is designed to ask for approval before taking important steps, but it won't always ask first.